**Q: How finely can Anthropic break down usage from our self-hosted Claude Managed Agents server when it calls the Claude API? Per organization only?**

Finer than that: by session, agent, or environment. With the Claude API as the inference provider (the service answering model calls), each model call carries up to three headers:

- `anthropic-managed-agents-session-id`: the session that the call serves
- `anthropic-managed-agents-agent-id`: that session's agent
- `anthropic-managed-agents-environment-id`: that session's environment

Anthropic can use them to attribute usage, and no setting turns them off. The values are IDs that your own server generated. An ID contains no name and no content, though it does encode the time at which your server created it.